`CLAUDE_CODE_DISABLE_WEB_FETCH` is an environment variable added in Claude Code 2.1.285 that turns off the WebFetch tool. That release also changed when WebFetch is offered in organization sessions. In Team and Enterprise sessions, and in sessions whose sign-in plan Claude Code can't determine, WebFetch is withheld until the organization policy loads, if that policy couldn't be loaded at startup.